**Q: Zoom WebSockets: any events for recordings or users, beyond the meeting ones?**

Yes. The table of common events in the `setup-zoom-websockets` skill, part of the Zoom plugin for Claude, includes three whose names fall outside the `meeting.` group. `recording.completed` signals that a cloud recording is ready. `user.created` signals that a new user was added, and `user.updated` signals that user details changed.

You choose which events to receive when adding the Event Subscription in your Server-to-Server OAuth app. The table covers common events only, and the skill points to `references/events.md` as its complete event types reference.